**`completion.values` in an MCP `CompleteResult`**

`completion.values` holds the completion strings that a Model Context Protocol (MCP) server sends back for a `completion/complete` request. In the 2026-07-28 schema its type is `string[]`, and it is the only required member of the `completion` object inside `CompleteResult`. The array must not exceed 100 items.

```json
{
  "resultType": "complete",
  "completion": { "values": ["python", "pytorch", "pyside"] }
}
```